**What a co-browsing agent sees when a customer types an SSN**

`***-**-****` is all that a joined support agent sees when the customer enters an SSN into a masked field. Date of birth is masked too, while the rest of the form stays visible, so the agent can mark each field with the pen tool and talk the customer through it ("Now your date of birth"). The Zoom Cobrowse session closes after form submission. This walk-through is the Multi-Step Form Assistance example in the Form Completion Assistant use case of the partner-built Zoom plugin, in Anthropic's knowledge-work-plugins GitHub repository.